**Runbook review: manual Entra setup for the Microsoft 365 connector for Claude**

The draft under review reads:

```
1. In Microsoft Graph Explorer:
   POST https://graph.microsoft.com/v1.0/servicePrincipals
   {"appId":"07c030f6-5743-41b7-ba00-0a6e85f37c17"}
2. Visit https://login.microsoftonline.com/{your-tenant-id}/adminconsent?client_id=07c030f6-5743-41b7-ba00-0a6e85f37c17
3. To restore one revoked permission, repeat step 2. Done.
```

**Step 1 adds only half of what is required.** That app ID belongs to M365 MCP Server for Claude. The tenant also needs a service principal (the app's service-level identity) for M365 MCP Client for Claude:

```
POST https://graph.microsoft.com/v1.0/servicePrincipals
{"appId":"08ad6f98-a4f8-4635-bb8d-f1a3044760f0"}
```

**Step 2 has the same gap.** Admin consent is granted in a browser once per app, so add the client's URL:

```
https://login.microsoftonline.com/{your-tenant-id}/adminconsent?client_id=08ad6f98-a4f8-4635-bb8d-f1a3044760f0
```

Tell the reader to substitute the organization's tenant ID for `{your-tenant-id}`. Also mention what to expect, which is a prompt at each URL to consent to the integration's delegated permissions on behalf of the organization.

**Step 3 hides a side effect.** Repeating admin consent is the right way to restore a revoked permission, but it doesn't restore just one. All permissions that the connector requests return, including the write permissions. The runbook needs a further step for revoking again those that should remain removed.

**A note for the help desk is missing.** While a Microsoft Graph permission stays revoked, attempts to access a resource with it return a "Failed to call tool" error. Members can keep Claude from trying such a tool by turning it off in their own Microsoft 365 settings.